An engineer at a design agency maintains an internal admin portal. Staff keep asking why Claude answers one colleague in terse bullets and another in long paragraphs, and she has been collecting screenshots of everyone's saved standing instructions to compare them.

The Compliance API on Claude Platform can read that text directly. `GET /v1/compliance/organizations/{org_uuid}/user_preferences` returns the instructions that current members of one organization have saved for Claude. Two settings are covered:

- `conversation_preferences` holds what the member wrote under **Instructions for Claude** in claude.ai.
- `cowork_global_instructions` holds the member's **Global instructions** in Cowork.

She replaces `{org_uuid}` with the organization's `uuid` and shows both fields in her portal. The endpoint is in beta, and it is available only for Claude Enterprise organizations, so the agency's organization has to be one of those.